On 2026-09-22 the model `claude-opus-5-5` was added to ClaudeForFoundationModels, Anthropic's project at anthropics/ClaudeForFoundationModels. The name is close to `claude-opus-5`, but the two models came in separate releases. The earlier `claude-opus-5` dated from version 0.1.4 on 2026-07-24, while the release that brought `claude-opus-5-5` was version 0.2.1.